**Real evidence over plausible figures: capability, machining data and templates in Claude for Manufacturing**

Claude for Manufacturing is a plugin in the `anthropics/claude-plugins-official` repository, provided as a reference implementation that is not actively maintained. Its `onboarding` skill sets the plugin up for one plant, and in Steps 7 and 9 it records what the plant actually does, not what sounds reasonable.

Step 7 opens with the capability profile: materials, processes, size envelope, demonstrated tolerance capability and certifications held. Claude is instructed to ask for capability the plant has demonstrated, not capability it aspires to, because work gets declined on the basis of this profile.

The same step gathers the machining data from which the `quote-build` skill derives hours. That data covers machine classes with their work centers, cell, setup hours and tool-change time; cutting data per material and tool class (SFM and chip load) or, in its place, the name of the plant's Fusion tool library; the variance-flag threshold; and the stale interval for cost history. Where Step 2 or 3 brought in a routing or asset export, most of these questions become "confirm or correct."

Each setup and tool-change figure must be labelled `basis: measured` or `basis: assumed`. The skill justifies this with a case in which an assumed 0.5-minute tool change explained a 36% hours gap while nobody could see that the number was a guess. An estimator's ballpark is therefore filed as assumed and never as plant data.

Step 9 handles documents in a similar way. Claude collects one real example of each of the five controlled documents and derives the template structure from it, never from a generic version. In the skill's words, a customer-required 8D (a problem-solving report) "has a contractual shape, and a plausible substitute is worse than an admitted gap."